Before a trial of an unreleased garden-tool lending site, the coordinator copies tester emails from a sign-up sheet. One reads `Name@Example.com`, with capitals. Another volunteer wrote `name@example.com` but mentioned that his Claude account uses a plus tag. Which entry will cause trouble at login?

Only the second one. The site uses Sign in with Claude (beta), and while its OAuth app is in testing, the **Test users** list decides who can sign in. An address must match the Claude account's address exactly, except that letter case doesn't matter. The capitals are harmless. The plus tag isn't ignored: `name+test@example.com` is a different address from `name@example.com`, so listing the plain form doesn't admit the tagged account.

The coordinator should enter the full tagged address on the **Settings** tab, click **Add**, and then click **Save changes**.